The `interleaved-thinking-2025-05-14` beta header is deprecated on Claude Sonnet 4.6 (`claude-sonnet-4-6`), but it does work there. Sent to the Claude API alongside manual extended thinking (`thinking: {"type": "enabled"}` with `budget_tokens`), it gives Claude Sonnet 4.6 interleaved thinking, meaning thinking between tool calls. The same model also supports adaptive thinking (`thinking: {"type": "adaptive"}`), a mode in which interleaving is automatic.